**Questions and answers: taking inventory with `anthropic_beta_deployments`**

*How do I see only recent deployments of one agent?* In the Anthropic Terraform provider's `anthropic_beta_deployments` data source, which lists Claude Managed Agents deployments, set `agent_id` to filter by agent and `created_at_gte` to return deployments created at or after a given time. Add `created_at_lte` for an upper limit. Each bound includes the moment that it names.

*What comes back for each deployment?* Entries in the `items` list are read-only. Identity and labels are in `id`, `name`, `description` and `metadata`. Times are in `created_at`, `updated_at` and `archived_at`. State and timing are in `status`, `paused_reason` and `schedule`. Session setup is in `agent`, `environment_id`, `async_tools`, `budget`, `initial_events`, `resources` and `vault_ids`.

*Which deployments are manual-only?* Those with a null `schedule`. A deployment that has one runs on a recurring cron schedule, and the cron variant carries computed timestamps showing the next fire times and the last run.

*Does `resources` reveal the credentials that were submitted with it?* Write-only credentials are omitted. The attribute otherwise echoes the input, listing the resources attached to sessions created from the deployment. Separately, `vault_ids` gives the IDs of the vaults that supply stored credentials for those sessions.

*What does a new session receive first?* The events in `initial_events`, which are sent to each session right after it is created.

*How much can `metadata` hold?* Up to 16 arbitrary key-value pairs, returned as a Map of String.